A site reliability engineer is writing up why Claude Code sessions began sending a new secret to an outside service on a particular afternoon. She wants two names for the timeline: who supplied the secret and who switched it on.

Both come from the Compliance API feed at `GET /v1/compliance/activities`, but from different events. The activity `ccr_agent_proxy_provisioning_link_enabled` marks the moment an organization owner enabled a credential that a teammate had submitted through an agent proxy provisioning link, the one-time link that lets a non-owner hand in a credential. Enabling switches the rule that was created disabled at submission over to enforce, and from then on the credential takes traffic.

The actor on the enabled event is the owner. For the teammate, she looks at the earlier `ccr_agent_proxy_provisioning_link_submitted` event, where the submitter is the actor.